**Isn't this contradictory? Claude's cache diagnostics says `messages_changed`, but most of my input was read from cache.**

It is rare, but consistent. Cache diagnostics reports whether your Messages API request differs from the one named by `previous_message_id`, while `usage.cache_read_input_tokens` reports what the prompt cache actually served. A `cache_miss_reason` of a `*_changed` type alongside a high read count means the change happened late in the prompt, and an earlier `cache_control` breakpoint (a marker for a cacheable prefix) still hit.

The impact is low, though the change is still worth fixing. For `messages_changed`, check whether an earlier message was edited, reordered or removed, and echo assistant `content` and tool results back verbatim.